**Q: Research Report Writer plugin: what's bundled in it?**

Two components appear under "What's included" on the Research Report Writer listing in the Claude marketplace on claude.com. The first is Pagespool for MarkItDown, a connector that connects to api.pagespool.com. The second is named research-report, and its description says that it answers a research question with figures and quotes taken from the text of the sources. Of the two entries, Pagespool for MarkItDown is the one whose listing names an address it connects to, while research-report is the one described in terms of the research task itself.